A custom data retention period set by an organization applies to Claude memory when two conditions hold: the period covers chats, and the new unified Claude experience is on for the organization. An entry not updated for longer than the period is deleted, and parts of an entry can be removed while the rest stays. Entries saved before the period was set are included, and the rule keeps running while memory is paused. Project memory is exempt and is deleted with its project. As with chats, Anthropic may retain content flagged by trust and safety systems or as required by law.